A security lead notices that a supplier's contract gives it five days to report an incident involving personal data. She asks whether that is too slow.

By the standard in the compliance-check skill of Anthropic's legal plugin, it is. The skill's checklist for Data Processing Agreements (DPAs) verifies that the processor will notify the controller of personal data breaches without undue delay, ideally within 24-48 hours. The notice must come in time for the controller to meet the 72-hour regulatory deadline; under GDPR, as the skill summarizes it, the supervisory authority is notified within 72 hours of becoming aware of a breach.

The skill lists a notification timeline longer than 72 hours as a common issue because it may prevent timely regulatory notification. Its standard position is to require notice within 24-48 hours. A qualified legal professional should review the redline, as the skill gives no legal advice.